The customer support team at a furniture retailer spends its whole day in Slack. Whenever someone wants Claude's help, they copy the messages out, paste them into a browser tab, wait for the answer, and carry it back. Team lead Marcus wonders whether Claude could simply be present where the team already talks.

Claude Tag does exactly this: it is the way to bring Claude into Slack. Marcus should give his Claude Enterprise administrator that name, because a request for a generic "chat integration" could be read as something else. The Microsoft 365 connector, for example, is a different integration that covers Outlook, OneDrive, Teams and other M365 services. For a team that works in Slack, the product to set up is Claude Tag.